**A starting design for a store's text-message helper**

Marisol sells computer accessories online and has asked a freelance programmer for an assistant that answers customers by text and can check what they bought. The programmer wants a small working pattern before designing anything larger.

The Claude Cookbook notebook "Tool choice" (published May 15, 2024) builds this kind of SMS chatbot in Python with the Anthropic SDK, using just two tools, which are functions that Claude can ask the application to run:

- `send_text_to_user` sends a text message and takes one required string input, `text`.
- `get_customer_info` looks up a customer and takes one required string input, `username`. It returns the username, email, and previous purchases.

Both are simple stand-ins: the first prints the message, and the second returns fixed sample purchases. The chatbot runs on `claude-haiku-5-5` with `tool_choice={"type": "any"}`, a forced setting that Claude Opus 5.5, Claude Sonnet 5.5, and Claude Fable 5.1 reject with a 400.